**Q: What does a read-only Claude Code subagent file look like? I want one that reviews code without touching it.**

Here is a complete example, saved as `~/.claude/agents/code-improver.md`:

```markdown
---
name: code-improver
description: Scans files and suggests improvements for readability, performance, and best practices. Use after writing or modifying code.
tools: Read, Grep, Glob
model: sonnet
---

You are a code improvement specialist. For each issue you find, explain
the problem, show the current code, and provide an improved version.
```

The YAML frontmatter between the `---` lines holds the `name`, the `description` that Claude uses to decide when to delegate, the `tools` list, and the `model`. This read-only version lists just Read, Grep and Glob as tools. The Markdown body below the frontmatter is the subagent's system prompt. Because the file is in `~/.claude/agents/`, it works in every project on your machine.